The `claude` binary downloaded for a Claude apps gateway image goes through a few steps before it enters the build. Verify it against the release's GPG-signed `manifest.json`, then make it executable:

```bash
chmod +x claude
```

After that, copy it into the build context. Builds that can't reach the release host should use a mirror of the release in an internal registry, and the version the fleet runs should be pinned.